**The Python `OpenAI` client configured for Claude**

`OpenAI`, the client class in the OpenAI Python SDK, calls Claude through the OpenAI SDK compatibility layer once it receives a Developer API key as `api_key` and the Claude API endpoint as `base_url`. Its `chat.completions.create` method then takes a Claude model name and a list of messages, and the reply text is in `response.choices[0].message.content`.

```python
import os

from openai import OpenAI

client = OpenAI(
    api_key=os.environ.get("ANTHROPIC_API_KEY"),
    base_url="https://api.anthropic.com/v1/",
)

response = client.chat.completions.create(
    model="claude-opus-5-6",
    messages=[
        {"role": "system", "content": "You are a helpful assistant."},
        {"role": "user", "content": "Who are you?"},
    ],
)

print(response.choices[0].message.content)
```